**A helper agent that never goes quiet and never finishes**

Ingrid's travel-planning service uses the Claude Agent SDK, with a main agent that delegates hotel research to a helper. She set a timeout variable expecting it to cut the helper off, but the helper kept producing output far beyond that time.

The variable, `CLAUDE_ASYNC_AGENT_STALL_TIMEOUT_MS`, sets a stall watchdog. It fires when a subagent stops producing output, and it is not a total-runtime deadline. A busy subagent that keeps emitting output does not trigger it.

The Agent SDK has no per-subagent wall-clock deadline. To bound the helper, Ingrid caps it with `maxTurns` in its `AgentDefinition`, which limits how many turns that subagent takes. She can keep the watchdog as well, because it covers a different failure: a subagent that has gone silent.